When your own computer can't be selected in the environment selector of the Claude desktop app's Code tab, and its tooltip reads **Disabled by your organization**, that is the effect of a managed setting. Windows users see the WSL entry grayed out likewise; whether WSL sessions run on a managed device is a separately governed matter. New sessions then start on the first SSH connection, when one is configured. The setting is `disableDesktopLocalSessions` at `true` (Claude Desktop v1.37937.0 or later).